Section 10.9 of the clinical-trial-protocol skill (Anthropic's anthropics/healthcare repository) lists which trial records to retain. Regulatory documents come first: the protocol, amendments, informed consent form (ICF) versions, institutional review board (IRB) approvals and FDA correspondence. The list continues with source documents such as medical records, lab reports and imaging, then electronic or paper case report forms (CRFs), monitoring reports, safety reports and the final study report. After study closure, records are archived per sponsor procedures, and sites are notified when records may be destroyed.